A mobile-app team lets its GitHub Actions pipelines launch release-notes agents on a server it hosts. The draft configuration still has a leftover `"eng-*"` pattern and a `default_role` line, and a reviewer asks whether they can stay.

Both must go. GitHub Actions, like Google, has one issuer URL for all customers, so on a self-hosted Claude Managed Agents server only the `roles` entries keep outsiders out. After setting `groups_claim` to a claim whose values only your callers hold, follow three rules in the `auth.issuers` entry. List each allowed value in quotes as a `group`, using no `*` or `?`. Delete every other `roles` entry. Leave `default_role` unset.

```yaml
groups_claim: repository_owner_id
roles:
  - group: "<your repository owner ID>"
    role: user
```

The placeholder stands for the team's own exact value of the `repository_owner_id` claim.